**Asking a follow-up once `query()` has returned**

Suppose an application using the Claude Agent SDK passed a prompt string to `query()`, received Claude's answer, and now has a second question about the same work. The first call, known as a single-shot call, finished when Claude answered. To ask the second question, the application starts another call and has it resume the session.